A pull request on a pet-care advice app adds a `fixtures/` folder of recorded Claude API conversations, with pet names swapped for placeholders, to track a reasoning-loss bug on Claude Haiku 5.5. Both choices need reversing.

The placeholders spoil the test. Preserved thinking validates a replayed `thinking` block against the conversation that produced it, and the check compares the bytes, so any redaction breaks the measurement. A capture therefore remains the conversation exactly as end users had it and has to be handled as such. It belongs outside the repository, or in a path that version control ignores. Neither the captures nor an eval set derived from them should ever be committed. The diagnostic scripts run only on a machine permitted to hold that data, and the files get deleted once the work is finished.